Omar owns a catering company and approved his burgundy and cream colors during setup. He expects the reports he requests later to match, without his website being examined again each time.

Anthropic's Small Business plugin arranges this at onboarding. Its smb-onboard skill tells Claude to store the resolved brand values, not the raw scrape of the site, in the Brand colors and Logo fields of the `## Business context` block. The format for that block is given in the file onboarding uses as its checklist, onboard-checklist.md. Saving finished values means that every later skill's artifact reads the same tokens without re-deriving them. For Omar, the colors he confirmed once are the ones that later skills pick up from those fields.